Asking for a design to be "clean and minimal," or ruling out a single color, tends to trade one fixed palette for a different fixed palette on Claude Sonnet 5. Real variety usually does not result. The underlying behavior matters for teams building enterprise apps, fintech or healthcare products, dev tools, or dashboards, where a house look may be unsuitable: given an open-ended frontend brief, Claude Sonnet 5 might fall into a consistent default visual style.